**One grade and several measurements: what an eval records for each case**

Evaluating an application built on the Claude API means running it against a set of example inputs and writing down what happened. Two kinds of information come out of each run, and they answer different questions.

The first is the grade. A grader takes the app's output for one input and reduces it to a score or to a pass/fail result, and no input is exempt from this. Picking the grader starts from the shape of the output. When the output space is constrained, as with a number or a label from a closed set, a deterministic programmatic check measures the answer itself. When it is open-ended, as with prose that has many valid phrasings, such a check is brittle and a judge is the better fit. Among the methods that suit the shape, the right one is the least expensive that still measures what the app's owner cares about.

The second kind is the side-channel metrics, which the eval runner (the script that executes the app on each input) can log next to the grade. Some describe how much the response took: its cost, its latency, the number of tool calls it made, and its length counted in words or tokens. Others describe how the response went: whether the model refused, and whether it hit `max_tokens`.

Take an app that turns meeting notes into action items. On one case the grade may be a pass while the log shows high latency. On another the grade may be a fail while the log shows that the response hit `max_tokens`. Because the measurements are stored apart from the grade, both facts stay visible for each case.